**Keeping a plant report from scrolling sideways**

A page produced by a Claude for Manufacturing skill should never scroll horizontally, so each wide table is placed in a separate wrapper set to `overflow-x: auto`. The content around it is divided into bordered cards, which are stacked using `gap` instead of margins. Each card uses the `--paper-raised` token as its background over `--paper`, a hairline `--line` border, rounded 4px corners and `1.5rem` padding. The plugin's shared style guide, `shared/artifact-style.md`, calls this layout the panel pattern and implements it with the `.panel` class:

```css
.panel {
  background: var(--paper-raised);
  border: 1px solid var(--line);
  border-radius: 4px;
  padding: 1.5rem;
}
```